**Q: I was going to dump the environment variables into the log to debug a GitHub Actions workflow in claude-agent-sdk-python, but I suspect that's against the repo's rules. Is it?**

Your suspicion is right. The CLAUDE.md file of the anthropics/claude-agent-sdk-python repository says never to print tokens or environment variables in workflow logs. The rule names both, so it covers environment variables in general and not only the ones that hold tokens, and it states no exception for debugging.

The same sentence in CLAUDE.md, part of its security hardening guidance for GitHub Actions, gives a second rule: keep each workflow's `permissions:` block minimal. That applies to every workflow in the repository.